**Q: I assume the small-business plugin's ban on repeating things like Social Security numbers only covers what customers see. A spreadsheet or CRM note for my own use would be fine, right?**

No. In Anthropic's small-business plugin (repository anthropics/knowledge-work-plugins), the shared file `small-business/shared/personal-data.md` lists fields that are never reproduced "in any output," such as Social Security numbers, dates of birth and full card numbers. It names the places explicitly: not in chat, not in an HTML artifact, not in a Notion or Canva page, not in a spreadsheet, not in a CRM note, not in a draft email and not in a log line. Spreadsheets and CRM notes are both on that list.